**Q: Our agent only does what it's asked. How do we get it to take more initiative, and can it just choose its own goal?**

Give it a north star, and set that north star yourselves. In Claude Academy's course "Building Effective Human-Agent Teams," the north star is the written goal the team is working toward, and setting one makes agents more proactive. An agent that knows the goal can bring the team useful work toward it.

The agent should not pick the goal. The course is firm that humans always set the north star. An AI can propose wording, as in the course's roster prompt, which asks for a one-sentence north star so the human can correct it, but the decision stays with people.